**Four brainstorming modes and the skill that lists them**

Problem exploration, solution ideation, assumption testing, and strategy are the four modes of brainstorming recognized in Anthropic's Product Management plugin. They are packaged with product management frameworks, the structure of a session, and the behaviors of a thinking partner. The skill that brings these subjects together is `product-brainstorming`, published with the plugin in the anthropics/knowledge-work-plugins GitHub repository.